A Go service that starts many sessions in Claude Managed Agents does not need a fresh agent for each one. Agents persist, so the pattern is to create once and reference by ID. The value worth keeping is the agent ID returned at creation time: store it, load it later, and pass it to every subsequent session creation. In the Anthropic Go SDK, the call that produces this ID is `client.Beta.Agents.New`, and the call that consumes it, session after session, is `client.Beta.Sessions.New`.